Priya runs Claude Code on a corporate network where every request passes through an internal gateway set with `ANTHROPIC_BASE_URL`. She is debugging the gateway and wants Claude Code to stop closing streaming connections that go quiet, so she can watch what the proxy does.

One of the timers involved is Claude Code's byte-level streaming idle watchdog, which closes a stalled connection. When `CLAUDE_ENABLE_BYTE_WATCHDOG` is unset, this watchdog is on by default for direct Anthropic API connections, Claude Platform on AWS connections, and streaming responses on gateway connections reached through `ANTHROPIC_BASE_URL` or `ANTHROPIC_AWS_BASE_URL`. Priya's setup is in that last group.

```bash
export CLAUDE_ENABLE_BYTE_WATCHDOG=0
claude
```

A value of `0` force-disables the watchdog. It also turns off the first-byte deadline, the limit on waiting for a response's first byte, on connections where that deadline runs. A value of `1` force-enables the watchdog.